`unset ANTHROPIC_AUTH_TOKEN` begins the cleanup after interactive `org:admin` work on Anthropic's Admin API with the `ant` CLI. Next, `ant profile activate` returns to the profile that was marked `*` before the login, or to another profile if none was marked or `admin` itself was.

```bash
unset ANTHROPIC_AUTH_TOKEN
ant profile activate <profile>
```

With no other profile to switch to, the way out is `env -u ANTHROPIC_BASE_URL ant auth logout --all`. That command removes every profile and every credential, not just the admin ones.